**`auto_stop`: default and two exceptions**

`auto_stop` is on unless you change it. While it is `true` (`True` in Python), the work poller for self-hosted Claude Managed Agents environments (beta) posts a stop signal for a work item as soon as your loop body finishes with that item. The TypeScript name is `autoStop` and the Go name is `AutoStop`. Turn it off, with `False` in Python, `false` in TypeScript or `param.NewOpt(false)` in Go, in two situations: your loop hands items to `EnvironmentWorker`'s `handle_item()`, or your loop launches a sandbox for the item and moves on.